**Level one of progressive disclosure**

"Progressive disclosure" describes how Claude takes in Agent Skills in levels rather than all at once. Agent Skills extend Claude with expertise for jobs such as building presentations. The first level happens at startup and covers metadata alone, meaning each Skill's name and description. This is the same metadata that the Claude API's Skills API returns when Skills are listed. From it Claude determines which Skills are available, while their full instructions stay unloaded for the moment.